**Briefing: self-serve IP allowlists in the Claude Console (beta)**

On November 5, 2026, Anthropic announced that organizations can set up their own IP allowlist in the Claude Console. The feature is in beta and is listed for the Enterprise and API account types. The setting appears on the Console's Security page, where the allowlist is shown as on and the allowed addresses are listed.

*What it does.* An IP allowlist is a list of network addresses from which requests are accepted. In the Claude Console it limits where the organization's API keys work. When a request to a covered service comes from an address that is not on the list, the request is refused. Anthropic's stated purpose is to contain leaks: if a key gets out, the allowlist makes that key much harder to use, because requests to covered services from outside the listed addresses fail.

*What goes on the list.* An organization can add IPv4 addresses, IPv6 addresses or CIDR ranges. A CIDR range is a notation that describes a block of addresses instead of a single one. The limit is 1,000 per organization.

*Who manages it.* The organization sets up the list itself. Claude Enterprise admins can manage their own allowlist in the same way, and they do not need to go through Anthropic to do it.